**Q: Prompt caching rates for Claude Mythos 5.2? Need write and read, both durations.**

Three prices apply, each per million tokens (MTok):

| Caching operation | Claude Mythos 5.2 price |
| :-- | :-- |
| 5-minute cache write | $10 / MTok |
| 1-hour cache write | $16 / MTok |
| Cache read | $0.20 / MTok |

For comparison, the base input price of Claude Mythos 5.2 is $8 / MTok. Writing to the cache therefore costs more than ordinary input, and the 1-hour write costs double. A read costs 2.5% of the base input price. That percentage is not universal, because cache read pricing differs from one Claude model to another. Claude Mythos 5.2 requires verification through one of Anthropic's verification programs.